**Briefing: Questions About the Zoom Plugin's AI Integration Guide**

*Where is the guide and what does it cover?* It is a use-case document under the general skill of the Zoom plugin, which lives in the partner-built folder of Anthropic's knowledge-work-plugins GitHub repository. It explains how to add real-time AI to Zoom meetings through real-time media streams, specifically live transcription, sentiment analysis, meeting summarization and intelligent automation.

*How does media reach the AI system?* Data moves from the Zoom meeting to RTMS, which offers real-time media access, or to a bot SDK. That layer provides audio, video and transcript, and an AI/ML pipeline sits after it.

*Is an outside transcription service required?* No. An application can rely on Zoom's built-in transcript, delivered via RTMS. The alternative is to forward RTMS audio to an external speech-to-text service, with Whisper and Deepgram named as examples.

*What does the external route look like?* The example has three parts. It first creates a live Deepgram transcriber:

```javascript
const transcriber = deepgram.transcription.live({
  punctuate: true,
  interim_results: true,
  language: 'en-US'
});
```

Next, audio chunks from the RTMS client are handed to that transcriber:

```javascript
rtmsClient.on('audio', (audioChunk) => {
  transcriber.send(audioChunk);
});
```

Finally, a listener on the `transcriptReceived` event extracts the text and passes it onward:

```javascript
transcriber.on('transcriptReceived', (data) => {
  const transcript = data.channel.alternatives[0].transcript;
  processTranscript(transcript);
});
```

The settings turn on punctuation and interim results and fix the language at `en-US`, and the text is read from the first entry in the channel's `alternatives`.